Gabriel is a developer on his company's Team plan. He wants to know how much he has spent in usage credits this month and keeps messaging his manager to find out. A colleague who has a spending cap but has spent nothing yet wants to see that the cap is in place.

Both can look inside Claude Code by running `/usage`. Version 2.1.236, released on August 19, 2026, changed the command to show the usage-credits spend row for Team and Enterprise members. The same release made it show a capped row at 0% before anything is spent, so Gabriel's colleague sees the row reading 0% even with no spending so far. If the row is missing, `claude --version` tells them whether they are on 2.1.236 or later.